**Reading two messages from adding a Claude Code plugin marketplace**

`Invalid marketplace source format. Try: owner/repo, https://..., or ./path` means Claude Code couldn't recognize the location you typed, and the exit code is `1`. By contrast, `Marketplace 'your-marketplace' already on disk — declared in project settings` comes with exit code `0`: the marketplace was already on disk, and the repeat counts as success. Both messages come from `claude plugin marketplace add`, so a script that reruns the same add for a marketplace already on disk sees a successful exit.